A security analyst reviewing browser agents asks what happens after someone finds a trick that fools the model. For Claude in Chrome, Anthropic describes a feedback loop. It trains Claude against a growing library of prompt injection attacks, which are hidden instructions meant to turn an agent against its user. The library draws on three sources: Anthropic's internal automated attackers, external red-teamers, and real-world monitoring. When a new attack succeeds against a current model, it is added to the library, where it informs the training of future models and of the deployed safeguards so that they learn to recognize it. In its August 26, 2026 announcement, Anthropic said it had made Claude substantially more resistant to these attacks since it first wrote about its browser-use defenses in November 2025.